An error response of `error=invalid_client` or `invalid_request`, after an MCP client sends a URL as its `client_id`, is what the authorization server returns when the fetched metadata fails validation. Possible causes are a `client_id` that does not match the URL, a `redirect_uri` missing from the allowed list, an invalid document structure, or a domain that the trust policy rejects. These are the four Client ID Metadata Document checks described in SEP-991, the Model Context Protocol (MCP) proposal created 2025-07-07.